**What an MCP tool commits to by returning a task**

Once a client has received a task from a tool, the server has taken on state that lasts as long as the task does. It cannot fall back to stateless handling for that work, and all remaining exchanges must go through the Tasks API. In the terms of SEP-2322, the Model Context Protocol's Multi Round-Trip Requests proposal created 2026-02-03, there is no transition from the persistent (Tasks-based) workflow back to the ephemeral (stateless) one. The proposal is Final and omits protocol changes made after finalization.